**`get_stock_price`: a model tool description for the Claude API**

`get_stock_price` illustrates a well-written `description` in a Claude API tool definition. The text covers purpose, valid input, output, timing and limits in five sentences:

```json
{
  "name": "get_stock_price",
  "description": "Retrieves the current stock price for a given ticker symbol. The ticker symbol must be a valid symbol for a publicly traded company on a major US stock exchange like NYSE or NASDAQ. The tool will return the latest trade price in USD. It should be used when the user asks about the current or most recent price of a specific stock. It will not provide any other information about the stock or company.",
  "input_schema": {
    "type": "object",
    "properties": {
      "ticker": {
        "type": "string",
        "description": "The stock ticker symbol, e.g. AAPL for Apple Inc."
      }
    },
    "required": ["ticker"]
  }
}
```

The final sentence states what the tool leaves out, so its limitation is part of the definition.